`VaultIDs` in `anthropic.BetaSessionNewParams` attaches vaults to a Claude Managed Agents session in the Go SDK. A vault stores credentials for MCP server URLs, so this field is how the session obtains authentication for the servers its agent declares. It is a `[]string`, allowing one vault or several, and it appears next to `Agent` and `EnvironmentID`.

```go
session, err := client.Beta.Sessions.New(ctx, anthropic.BetaSessionNewParams{
    Agent:         anthropic.BetaSessionNewParamsAgentUnion{OfString: anthropic.String(agent.ID)},
    EnvironmentID: environment.ID,
    VaultIDs:      []string{vault.ID},
})
```